Amazon Bedrock (bedrock-runtime) lists 11 Claude models for classifier refusals, with the status Available in the Messages API. They are Claude Fable 5.2, Claude Mythos 5.2, Claude Fable 5.1, Claude Mythos 5.1, Claude Fable 5, Claude Opus 5.6, Claude Opus 5.5, Claude Opus 5, Claude Sonnet 5.6, Claude Sonnet 5.5 and Claude Haiku 5.5. Safety classifiers are checks that run on requests and responses, and a request that one declines ends with `stop_reason` set to `refusal`.